For a quilting app's fabric estimator, the developer wants the yardage answer in one box and a summary of the working in another. The first attempt read only the opening item of the reply and treated it as the answer.

A Claude API reply holds a list of typed blocks in `response.content`, so Python code loops over it and checks `block.type`. A `"thinking"` block keeps its content in `block.thinking`, and a `"text"` block keeps it in `block.text`. This Claude Opus 5.6 call uses adaptive thinking, and `"display": "summarized"` is needed because that model's thinking text is empty by default:

```python
response = client.messages.create(
    model="claude-opus-5-6",
    max_tokens=16000,
    thinking={"type": "adaptive", "display": "summarized"},
    output_config={"effort": "high"},
    messages=[{"role": "user", "content": "Yardage for 48 nine-inch squares?"}],
)

for block in response.content:
    if block.type == "thinking":
        print(f"Working: {block.thinking}")
    elif block.type == "text":
        print(f"Answer: {block.text}")
```